The auto-reply on a dog-grooming salon's booking page stopped answering, and the logs show that every call to the Claude API fails, even a one-word test message. The key and network check out. The freelancer who inherited the site finds this model ID in the settings:

```
claude-3-haiku-20240307
```

That ID belongs to Claude Haiku 3, which Anthropic retired on April 20, 2026. Since the retirement, all requests to the model return an error, so retrying, shortening the prompt or waiting will not bring the auto-reply back.

The fix is a change of model. Anthropic's recommended upgrade from Claude Haiku 3 was Claude Haiku 4.5. The freelancer points the booking page at Claude Haiku 4.5 and searches the rest of the site for leftover uses of the retired ID.